**`distinct_dropped_blocks` as the ranking measure for preserved-thinking fixes**

`distinct_dropped_blocks` is a value in the per-conversation summary of the replay probe, the tool that replays test conversations against the Claude API during a preserved-thinking migration. On models with preserved thinking, such as Claude Fable 5.2, editing earlier history invalidates later `thinking` blocks, which is called a prefix break. To rank a cause, sum `distinct_dropped_blocks` over every conversation whose first-break diagnosis carried that cause's pattern. The probe's summary supplies both the count and the diagnosis. The total is the cause's turns of reasoning lost, and the largest total is fixed first.